**Two ways a Managed Agents session counts active time**

When threads run concurrently in a Claude Managed Agents session, "how long was it active" has two answers. Totaling every thread's running time, so overlapping periods count once per thread, gives the number found in `stats.active_seconds`. Measuring the period in which one or more threads were running, so overlap counts a single time, gives the number found in `usage.active_seconds`. The shared field name hides this difference, so check the parent object.